**Getting a stack trace when the MCP Inspector fails**

When the MCP Inspector's web or TUI mode fails at the top level, you can have the error stack added to the message by setting an environment variable to a meaningful value, meaning anything other than `0`, `false` or empty. The `mcp-inspector` launcher checks `MCP_DEBUG` and `DEBUG` for this, and the TUI also checks both on its own. `DEBUG` remains usable as the npm `debug` package's namespace filter. CLI failures print a JSON error envelope regardless.

```bash
MCP_DEBUG=1 mcp-inspector --tui
```